**Getting to first output in under 2 minutes**

Less than 2 minutes between cloning and seeing an agent respond is the design target for the Claude Agent SDK workshop in Python, `anthropics/agent-sdk-workshop`. Only a few things happen in that window: the repository is cloned, `pip install` is run, and a local `.env` file is created from the example and given the API key. The command that then shows the output is `./workshop demo`.

```bash
cp .env.example .env
# paste the API key into .env
./workshop demo
```